Which answer belongs to which survey comment? Mei, a market researcher who writes her own Python, sent many customer comments to Claude at once. She planned to match answers back to her spreadsheet by comparing wording, which is slow and error-prone.

The Message Batches API, which runs many Messages requests asynchronously, already gives her a key. Every request in a batch gets a `custom_id`, an identifier she chooses at creation time, such as `question-0`. Each item from `client.beta.messages.batches.results(batch_id)` in the Anthropic Python SDK carries that same `custom_id`, plus a `result` whose `type` states the outcome of that request.

```python
import anthropic

client = anthropic.Anthropic()
outcomes = {}
for result in client.beta.messages.batches.results(batch_id):
    outcomes[result.custom_id] = result.result.type
```

Run once the batch's `processing_status` is `"ended"`, this maps each of her IDs to an outcome such as `"succeeded"`.